What does a lower barrier to building software mean for Japan, and how can someone get more involved in the Japanese Claude Community? Those two topics were on the bill for the end of Day 1 at a Code with Claude event. The supporting material came from how companies are taking up AI, top-down as well as bottom-up, and from the global Built with Opus hackathon. The listed speaker was Jun Tsuji, in a session on the democratization of software development.